Newly promoted to run a data team, a manager wants to hear from a peer about what made it easier to let staff experiment with AI.

Jake Hannan, Head of Data at Sigma, offers that view in Anthropic's case study on Snowflake and Claude. He said: "Being able to access world-class AI models, all within our trusted Snowflake environment, has been instrumental in giving our team the freedom to explore AI use cases without worrying about the safety of our data." The point of his remark is that the models are reachable inside an environment Sigma already trusts. The case study describes the arrangement behind it: Claude runs inside Snowflake's security perimeter, and Snowflake customers can build and deploy AI applications while keeping their data governed.